**Working out the bill for 4 million cached tokens**

At a multiplier of 0.025x on a $10 USD per million base input price, reading 4 million tokens from the prompt cache costs $1 USD, or $0.25 for each million. Those were the launch prices, on September 1, 2026, for Claude Fable 5.1 and Claude Mythos 5.1. Writing to the cache was not discounted in that release. Don't carry this arithmetic over to another Claude model: cache read pricing varies from model to model, so look up the rate for the one you call.